Starting cheap seemed natural to the author of a sports-recap writer on the Claude API. He tested the smallest new model at low effort, it missed his quality bar, and now he doesn't know whether to try a bigger model or more effort.

That dead end comes from the starting corner. Picture a grid with Claude model tiers as rows and effort levels as columns. From the bottom-left, a fail leaves two uphill directions and no way to choose without probing both.

The staircase walk enters at the top-left instead: the highest cost-plausible new-generation tier at low effort. Only that corner gives an unambiguous walk. A pass drops the rest of the row and steps down a tier. A fail presumes that lower tiers also fail at that effort and steps right to the next effort notch.